High-volume, latency-sensitive steps went to Claude Haiku 4.5, the hardest analytical work went to Claude Opus 4.6, and agentic workflows used Claude Sonnet 4.6 by default. This assignment of models by type of task described the production agent network of JAKALA, a Milan-based data and AI company, when Anthropic published its case study. JAKALA built that network on the Claude Agent SDK.